**Who decides how Claude reasons: the caller or the platform?**

If you need request-level control over whether Claude works through a problem before replying, the product that offers it is the Messages API, and the control is the `thinking` request parameter, written for example as `thinking={"type": "adaptive"}` in the Python SDK. If you build on Managed Agents, the question is settled for you. Reasoning stays on permanently, the configuration belongs to Managed Agents, and adding a `thinking` setting to the agent definition isn't possible because that field does not exist.